**Our legacy billing app still runs PHP 7.4. Can we drop in Anthropic's PHP library as is?**

Not on that version. The Anthropic PHP SDK, Anthropic's client library for the Claude API, requires PHP 8.1.0 or higher, so the app needs a PHP upgrade first. Any PHP application at 8.1.0 or above can use it.

Once the runtime qualifies, install two packages with Composer:

```bash
composer require "anthropic-ai/sdk" "guzzlehttp/guzzle:^7"
```

The first package, `anthropic-ai/sdk`, is the SDK. The second is Guzzle 7, an HTTP client. It appears in the command because it is the recommended client: the SDK sets it up for streaming responses with no extra work from you.